During the hard freeze that starts a month before a Model Context Protocol (MCP) release, a pull request against the specification is merged only once it has been approved and validated. Regression and conformance checks relevant to it are run, those who maintain the affected implementations review it, and any change in observable protocol behavior means updated conformance tests. The follow-up falls to the primary release manager: a record of the vote, decision, and validation results, notice to affected SDK maintainers, and revised release notes and SDK readiness summary. These steps close out the critical fix procedure.